`modernize-assess`, a command in Anthropic's code-modernization plugin for Claude Code, chooses between two modes by looking at the start of its arguments. When they begin with `--portfolio`, it runs Portfolio mode on the directory named next. In every other case it runs Single-system mode and treats the first token as the system name. For that reason flags belong after the name, in the form `<system> --show-secrets`; placed first, a flag would be taken for the name of the system.